A prompt template that drops context can make a Claude application score poorly in an eval even though the model is not at fault. So can an absent tool, too few allowed steps, or retries that are abandoned early. To locate the responsible layer, change only one side when that is practical: keep the model and alter its surroundings, or keep the surroundings and swap the model. This comparison separates scaffold limitations from model limitations.